**Should I set our Claude Enterprise group limits as low as possible to be safe? Usage stops at the exact number, right?**

It doesn't always stop at the exact number: usage can go slightly over a spend limit before it pauses. Setting the amount as low as possible also has a cost. A lower limit keeps spend close to plan, but it can pause members partway through work they rely on Claude for. A higher limit keeps work moving, but it lets spend build before you have looked at what it is going toward. Choose each group's amount from your organization's usage and spend data, such as the month-to-date spend and time at limit shown on the Usage page.